**`latency_s`, `tool_calls`, `web_searches`: exact names required**

`latency_s`, `tool_calls` and `web_searches` are examples of perf keys, the performance measurements on a `results.jsonl` row in the `/claude-api hillclimb` loop for Claude-powered apps. The report reads perf keys by exact name, so their spelling has to match:

```json
{ "case_id": "case_17", "rep": 0,
  "latency_s": 12.4, "tool_calls": 2, "web_searches": 1 }
```

The case identifier is treated more loosely. This row uses `case_id`, and `prompt_id` or `id` would be accepted in its place.